For a museum audio-guide app, a contractor has one afternoon to stop reprocessing the same exhibit catalogue on every visitor question. He doesn't want to reason about which piece of the request to flag.

The recommended route in the Claude API is automatic prompt caching. Adding `cache_control: { type: "ephemeral" }` as a top-level parameter of `client.messages.create` caches the last cacheable block in the request, with no per-block marking. In the TypeScript SDK it is a single line:

```typescript
const response = await client.messages.create({
  model: "claude-opus-5-6",
  max_tokens: 16000,
  cache_control: { type: "ephemeral" },
  system: catalogue,
  messages: [{ role: "user", content: "Who painted the harbour scene?" }],
});
```

One caution applies: caching is a prefix match, so if any byte in the prefix differs between calls, everything after that byte is invalidated.